**Q: Is there a prompt that reins in self-review at `max` effort on Claude Sonnet 5.5, and does quality suffer?**

At `xhigh` or `max`, this system prompt text directs the model's thoroughness to the task itself:

```text
When the work the user asked for is done and its checks pass, stop and report. Don't start extra rounds of review or hardening on your own, and don't launch reviewer subagents unless the user asked for a review. If you think a deeper review is worth doing, say so at the end.
```

In testing on coding tasks at `max` effort, quality did not change, the model stopped launching reviewer subagents, and session cost fell by about a third. The main agent's self-started review rounds become less frequent but don't disappear entirely.